**"Claude Design now follows your design system"**

"Claude Design now follows your design system" is the title of an entry that Anthropic published in the claude.com changelog on June 17, 2026. The entry is labeled Beta and describes an update to Claude Design. Its summary line names three things the product does: it keeps to a user's components across projects, it edits on the canvas, and it hands off to Claude Code.